A developer at a quiz app sends multiple-choice questions to Claude through the API and wants only the shortest possible reply back. His workaround is to let the whole response arrive and then slice off everything after the start of the string in his own code.

The request parameter `max_tokens` does this job directly. It limits how many tokens, the units in which a response's length is counted, Claude returns. To limit Claude's response to a single token, he sets the value to 1 in his request:

```json
"max_tokens": 1
```

With that setting, the response is capped at one token, so he has no long reply to trim. The technique is given in an evaluation answer in the Claude Cookbook guide "Retrieval augmented generation" (July 2, 2024), where both the generated and reference answers named `max_tokens` with a value of 1.